**Metaview plugin: sequence tools**

The Metaview plugin for Claude includes five tools whose names refer to sequences:

```
list_sequences
manage_sequence
list_sequence_candidates
manage_candidate_sequence
find_candidate_in_sequences
```

It also includes one tool named for permissions:

```
list_send_on_behalf_permissions
```

These six are the final entries in the list of 16 tools on Metaview's Claude marketplace page. Metaview describes itself there as "The AI platform for recruiting."